**Hi, I'm fairly new to this. I read an RBAC group through the Anthropic Terraform provider and `role_ids` came back as `null`. Does that mean the group has no roles?**

No, `null` does not tell you that. In the Anthropic Terraform provider's `anthropic_beta_rbac_group` data source, `role_ids` lists the RBAC (role-based access control) Role IDs attached to the group, and a `null` value means that role data was temporarily unavailable. That is a different result from an empty list. The documented step is to retry the read so you can distinguish the two cases. Until a retry returns a list, whether empty or populated, you don't know which roles are attached to the group.